# Worked example: reading a Claude Messages API event stream

A request to Claude Opus 5.6 with `"stream": true` returns server-sent events (SSE), each made of an event name and a JSON payload. Here is a complete stream for a short text answer:

```sse
event: message_start
data: {"type": "message_start", "message": {"id": "msg_1nZdL29xx5MUA1yADyHTEsnR8uuvGzszyY", "type": "message", "role": "assistant", "content": [], "model": "claude-opus-5-6", "stop_reason": null, "stop_sequence": null, "usage": {"input_tokens": 25, "output_tokens": 1}}}

event: content_block_start
data: {"type": "content_block_start", "index": 0, "content_block": {"type": "text", "text": ""}}

event: content_block_delta
data: {"type": "content_block_delta", "index": 0, "delta": {"type": "text_delta", "text": "Hello"}}

event: content_block_delta
data: {"type": "content_block_delta", "index": 0, "delta": {"type": "text_delta", "text": "!"}}

event: content_block_stop
data: {"type": "content_block_stop", "index": 0}

event: message_delta
data: {"type": "message_delta", "delta": {"stop_reason": "end_turn", "stop_sequence":null}, "usage": {"output_tokens": 15}}

event: message_stop
data: {"type": "message_stop"}
```

**Opening.** The `message_start` event delivers a `Message` object whose `content` array is still empty and whose `stop_reason` is `null`.

**Content.** Every block is bracketed by `content_block_start` and `content_block_stop`, with at least one `content_block_delta` in between. This stream has a single block at `index` 0. Its two `text_delta` payloads, joined, give `Hello!`.

**Top-level changes.** After the blocks come one or more `message_delta` events, which update fields of the final `Message`. Here the update sets `stop_reason` to `end_turn`.

**Closing.** A single `message_stop` ends the stream.

**How many output tokens were used?** The answer is 15. Counts in the `usage` field of `message_delta` are cumulative, meaning each is a running total. When a stream contains several `message_delta` events, take the latest figure, because summing them would overcount.